A game studio has two teams using Claude Platform on AWS: one writes character dialogue, the other triages player bug reports. The lead wants the dialogue team's IAM role kept away from the bug team's resources, and her current safeguard is an allowlist inside a home-made proxy.

AWS IAM can do this job, because workspaces are the primary IAM resource on Claude Platform on AWS. An IAM policy grants or denies access to a specific workspace by naming its ARN:

```text
arn:aws:aws-external-anthropic:{region}:{account-id}:workspace/{workspace-id}
```

Filled in, it reads:

```text
arn:aws:aws-external-anthropic:us-west-2:123456789012:workspace/wrkspc_01AbCdEf23GhIj
```

The ID in the resource segment is the same `wrkspc_`-prefixed value that requests carry in the `anthropic-workspace-id` header, so she can copy it from each team's client configuration. She gives each team a workspace and writes policies against the matching ARN.